**We run Claude through Microsoft Foundry, and I want a script that pulls down the content of a Skill version. Any catches with Agent Skills there?**

There are two, and the second affects your script directly. First, Agent Skills on Microsoft Foundry work with Hosted on Anthropic deployments only, so check which kind of deployment you have.

Second, Foundry does not support the skill version download endpoint:

```
GET /v1/skills/{skill_id}/versions/{version}/content
```

A script built on that call cannot rely on it when targeting Foundry, even with a Hosted on Anthropic deployment. The Agent Skills feature itself is stable on Microsoft Foundry (hosted on Anthropic), subject to these two limits.